Among its warnings for discounted cash flow (DCF) builds, the dcf-model skill in Anthropic's anthropics/financial-services repository lists five flaws in growth assumptions. The first is a terminal growth rate greater than WACC (the weighted average cost of capital), which the skill says creates infinite value. The remaining four are projection growth rates inconsistent with historical performance, ignoring the growth constraints of the industry, revenue growth that is not aligned with unit economics, and margin expansion that has no operational justification.